Section 7 of the GNU GPL v3.0 lists six kinds of terms that may supplement the License for material added to a covered work, if that material's copyright holders authorize it. They are terms (a) disclaiming warranty or limiting liability differently from sections 15 and 16, (b) requiring preservation of specified reasonable legal notices or author attributions, (c) prohibiting misrepresentation of origin or requiring modified versions to be marked as different, (d) limiting publicity use of licensors' or authors' names, (e) declining to grant trademark rights, and (f) requiring indemnification of licensors and authors by anyone who conveys the material with contractual assumptions of liability.